**Q: Claude wrote the skill from my project and I saved it. Fine to send it straight to the team? This is Claude Desktop on Claude for Government.**

Read it first. Open **Plugins** in the sidebar, then **Skills**, and open the skill. Review its description and all of its instructions, not only the opening lines.

Three things need checking as you read:

- The steps match how your team works.
- The skill holds no passwords or private details.
- Your agency's policies allow sharing it.

Trying the skill comes next, by sending one of Claude's suggested test requests in a new conversation outside the project. Sharing follows the review and the test.